**Where the beta value `efs-2026-10-01` appears**

The value `efs-2026-10-01` is sent in the `anthropic-beta` header when listing an organization's External Storage through the Claude API. The example calls pair it with `2026-10-21` in the `anthropic-version` header. In curl, the two headers are written as follows:

```bash
-H 'anthropic-version: 2026-10-21' \
-H 'anthropic-beta: efs-2026-10-01'
```

The call that uses these headers is List External Storage, a beta endpoint reached at `GET /v1/organizations/external_storage`.